**The shared-limit note for Claude Fable 5.1 at `xhigh` and `max` effort**

The shared-limit note goes at the end of the user message and makes Claude Fable 5.1's thinking much shorter on prose and code requests. Replace `[max_tokens]` with the request's real `max_tokens` value, such as 64,000. The note begins:

```text
Everything produced in one reply, including any reasoning or drafting done before the reply, counts toward a single limit of about [max_tokens] tokens.
```

It goes on to warn against composing the deliverable in full twice, and directs effort toward understanding the request, checking inputs, and settling structure and other difficult decisions.